**`CONTEXT7_API_KEY` environment variable**

`CONTEXT7_API_KEY` is the environment variable that carries a user's API key to the Context7 plugin for Claude Code, so that the user's own Context7 plan is used. It is exported before Claude Code is launched, for example from a shell startup file:

```bash
# e.g. in ~/.zshrc or ~/.bashrc
export CONTEXT7_API_KEY="your-api-key"
```

The plugin's MCP server configuration reads the variable automatically. Claude Code has to be restarted once the variable has been set, and usage can then be checked in the Context7 dashboard at context7.com/dashboard.